**Got a URL for the Platform Zero Data Retention terms? Does it work the same if we use Amazon Bedrock?**

For an organization on the Claude API, sign in to the Verification Portal at https://portal.anthropic.com/programs/platform-terms and select the organization. Amazon Bedrock is the exception: if you use it, you start in AWS instead. The person accepting should be an admin of the organization that creates your user profiles, and the terms sit under **Programs**. Don't accept as soon as the page loads, because accepting too early can give zero data retention (ZDR) to customers of yours who aren't eligible. If the portal doesn't show the terms, ask your Anthropic account team before you continue.